# Builders in the Anthropic Java SDK

In the builder pattern, code asks a class for a builder, calls one method per setting, and ends the chain with `build()` to obtain the finished object. The Anthropic Java SDK, which gives applications on Java 8 or later access to the Claude API through synchronous and asynchronous operations, uses this pattern to create requests. The same pattern also configures clients.

## Building a request

`MessageCreateParams` describes one message request:

```java
MessageCreateParams params = MessageCreateParams.builder()
    .maxTokens(1024L)
    .addUserMessage("Name three uses for a hash map.")
    .model(Model.CLAUDE_OPUS_5_6)
    .build();
```

Each method supplies one part. `.maxTokens(1024L)` fixes the token limit, written with the `L` suffix. `.addUserMessage(...)` contributes the user's turn. `.model(...)` chooses the model, here through `CLAUDE_OPUS_5_6`, a constant on the `Model` class. The parameters object exists once `.build()` has run.

## Building a client

An `AnthropicClient` is the object that sends requests. To configure one by hand, with no reliance on system properties or environment variables, start at `AnthropicOkHttpClient.builder()`:

```java
AnthropicClient client = AnthropicOkHttpClient.builder()
    .apiKey("my-anthropic-api-key")
    .build();
```

The client builder can also mix both kinds of configuration. Placing `.fromEnv()` in the chain reads system properties or environment variables, and `.apiKey(...)` provides the key from code:

```java
AnthropicClient client = AnthropicOkHttpClient.builder()
    .fromEnv()
    .apiKey("my-anthropic-api-key")
    .build();
```

## How the two meet

The chains produce different things and are used at different rates. An application should create a single client, because each client owns a connection pool and thread pools that are more efficient when shared. Request parameters are built as needed and handed to that client with `client.messages().create(params)`.